Working on a very long product page, a web tester wants to know whether an automated assistant can jump to a button near the bottom, locate a certain phrase and look closely at one corner of the layout. The custom browser tool in Anthropic's browser-use-demo quickstart has a capability for each of these. Element targeting lets Claude interact with an element through either a `ref` parameter, an identifier generated for that element, or a coordinate parameter. Smart scrolling goes to a specific element or moves in a specific direction. Page search finds text on a page and highlights it. Visual capture takes screenshots and also captures zoomed regions. The tester can try them by starting the demo and typing requests into its Streamlit interface, keeping in mind that the demo is meant for learning and development only.